Battlecard Maintenance is the guidance in the competitive-brief skill of Anthropic's marketing plugin for keeping a one-page competitor reference current. It says to review and update the card quarterly at minimum, and to update it immediately after major competitor announcements. It also says to incorporate win/loss feedback from the sales team and to track which objection-handling responses are most effective.